**Q: Building on Claude Managed Agents. A Messages API tutorial told me to put my function in the request's `tools` and answer with `tool_result` blocks. Same deal here?**

Not quite, since custom tools are wired up differently in each product. The tutorial is right about the Messages API: there you define tools in the request's top-level `tools` parameter and send your function's output back as `tool_result` blocks.

Managed Agents moves the declaration onto the agent itself. Each of your tools is declared on the agent with `type` set to `"custom"`. When the agent calls one, the call reaches you as an `agent.custom_tool_use` event, so that is the event your application should watch for.